**Customers never see the routing step, so does customer happiness belong in our evaluation of a Claude ticket router at all? If so, what target?**

Yes, include it, because effective routing contributes to higher satisfaction. Customer satisfaction (CSAT) scores reflect how happy customers are with the support process overall, and they are often gathered through post-interaction surveys. Aim for CSAT of 90 percent or higher. Top performers often achieve satisfaction rates of at least 95 percent. CSAT is among the common success criteria that are useful regardless of whether an LLM is involved, so it fits a Claude-based routing system as well as any other.